**Q: We're moving to message threads on the Claude API. Since we stop re-sending history, can I rip out prompt caching?**

Keep it. A message thread caches nothing, and the model still reads the whole conversation on every call. The two features remove different work. Prompt caching spares the model from reprocessing the prefix, the part of the prompt that repeats from call to call. A thread spares your client from uploading the conversation again, because calls after the first send only their new messages.

Dropping caching would bring back the prefix reprocessing, which the thread does nothing about. Treat the thread as an addition, and measure it on top of caching, with caching on in both the threaded and unthreaded versions.